Checking whether a system works takes little context, because a checker can test it as a black box without knowing the whole story of its construction. That property lets one multi-agent pattern avoid the "telephone game" problem, in which every handoff between agents degrades information. The pattern gives one agent no job other than testing or validating what the main agent produced. Anthropic's January 2026 article "Building multi-agent systems: When and how to use them" calls it the verification subagent and reports that it works consistently well across domains.